**"Sync now" in Claude projects**

"Sync now" is the control in a Claude project that fetches the latest changes from a GitHub repository added through the GitHub integration. Clicking it updates all the files and folders that were previously selected from that repository. It is meant for the case where the repository has been updated after it was added to the project.